A QA engineer named Rosa is writing tests for a change to anthropic-sdk-typescript that touches streaming and header handling. She has started on a small parser for streamed events, pasted six nearly identical tests, and typed out a long expected object by hand.

The testing rules in the repository's CLAUDE.md redirect each of these. Tests reuse SDK internals such as `_iterSSEMessages`, and contributors don't write a second SSE (server-sent events) parser. Cases that differ only in input use `test.each`. Large expected values use snapshots.

Her change also adds a rule for how headers are merged, which has its own requirement: a new header merge rule needs a case in `tests/buildHeaders.test.ts` for each `HeadersLike` shape. Rosa deletes her parser, folds the six tests into one `test.each`, snapshots the long object, and adds one header case per shape.